Exit status 126 is what the `claude` command returns when npm has skipped the install script of Claude Code, Anthropic's agentic coding tool. The error shown in this case includes the command that repairs the install. Both the exit status and the more helpful error came in Claude Code 2.1.346, as an improvement to installs made with npm 12.